**A plugin rollout script loses its command**

Aisha, a workplace technology administrator, has a script that writes the installation setting for each of her company's Claude plugins. It uses a beta command of Anthropic's `ant` CLI named `set`. After she upgrades to version 2.20.0, that name no longer matches a command.

The 2.20.0 release (2026-12-14) added support for plugins and plugin marketplaces outside beta. As part of it, the beta method in the SDK libraries and the beta command in the CLI that write a plugin's installation setting were renamed from `set` to `update`, the name they have outside beta. Aisha should change the script to call `update`.

Two related changes came with it. The beta plugins methods and commands stopped sending the `ce-plugins-2026-09-01` beta header, which the API no longer needs. An installation setting's target also lost its `organization_member` variant, so code referring to that variant needs revising.